**Q: HyperFrames connector for Claude: which tools does it expose?**

The HyperFrames by HeyGen connector, which lets Claude edit video, lists nine tools in the Claude marketplace:

```
video_edits_open_panel
video_edits_wait
video_edits_apply
video_edits_list
video_comments_read
video_share_page
compose
get_project_status
video_edits_auto
```

Five of them share the `video_edits_` prefix: `video_edits_open_panel`, `video_edits_wait`, `video_edits_apply`, `video_edits_list` and `video_edits_auto`. Two more start with `video_` but sit outside that group, namely `video_comments_read` and `video_share_page`. The remaining pair, `compose` and `get_project_status`, carry no video prefix at all. HeyGen lists these tools for a connector whose stated purpose is editing videos and building motion effects, hooks and captions with Claude.